Which model should a real estate listing writer use if it calls Amazon Bedrock's `bedrock-runtime` endpoint and needs live progress text while Claude reasons? The developer wants one whose listing for the feature has no caveat attached.

Thinking titles, the short status lines streamed during reasoning, are in beta on the Messages API at `bedrock-runtime` for these models:

- **Fable:** Claude Fable 5.2, 5.1 and 5
- **Mythos:** Claude Mythos 5.2 and 5.1
- **Opus:** Claude Opus 5.6, 5.5, 5, 4.8 and 4.7
- **Sonnet:** Claude Sonnet 5.6, 5.5 and 5
- **Haiku:** Claude Haiku 5.5

Four older models (Opus 4.6, Opus 4.5, Sonnet 4.6 and Haiku 4.5) are also listed, but they might reject the beta header with a 400 error. With any choice, the app streams, sets `thinking.display` to `"titles"`, and sends `thinking-display-titles-2026-12-01`.